`CLAUDE_CODE_AUTO_MODE_SERVER=0` is a temporary Claude Code setting that can turn off auto mode's server-side checks. In auto mode, a classifier checks actions such as shell commands before they run. From February 16, 2027, at 18:00 UTC, Claude Code v2.1.345 or later stops sending its own classifier requests when the variable is `0`, on any provider. Outside cloud sessions, it also ignores the `0` from that date and asks the server to check every action that needs a check. Manual mode or Accept edits mode avoids those checks for most actions.